**Version export for long-term memory history**

Export through the API is the way to hold on to memory versions in Claude Managed Agents beyond their retention period. A memory version is the immutable snapshot created by each mutation in a memory store (beta), and past versions might be deleted after 30 days. In the Python SDK, listing returns a store's versions newest first, and retrieving one adds its full `content`:

```python
versions = client.beta.memory_stores.memory_versions.list(store.id)
for v in versions:
    full = client.beta.memory_stores.memory_versions.retrieve(v.id, memory_store_id=store.id)
    print(full.id, full.content)
```